Keiko in finance is forecasting next quarter's Claude spending. The company plans to keep Claude's processing on US servers, and she has added a flat surcharge to every usage line in her spreadsheet.

The charge depends on the model. On a usage-based Claude Enterprise plan with US-only inference turned on (the setting that keeps model processing within the United States), usage of Claude Opus 4.6, Claude Sonnet 4.6, and later models is billed at 1.1x standard API rates. Requests on Claude Opus 4.5, Claude Sonnet 4.5, Claude Haiku 4.5, or earlier models stay at the standard rate. So $1,000 of Claude Sonnet 4.6 usage at standard rates becomes $1,100, while $1,000 on Claude Haiku 4.5 remains $1,000. An organization whose setting is locked on by contract or by an earlier opt-out from global routing keeps its existing pricing terms.